Back wages, taxes, benefits, penalties and private-action risk are the exposures a company faces when it misclassifies a worker, and in several states misclassification is strict-liability. That is the stated caution in the gate text that Claude shows a user whose Role is Non-lawyer before giving a final call on employee, contractor, agency or vendor status. The gate belongs to the `worker-classification` skill, found in the employment-legal plugin of Anthropic's claude-for-legal GitHub repository.